**Three clients, one beta: comparing cURL, the SDK and the `ant` CLI for self-hosted files**

On a self-hosted Claude Managed Agents server, the Files API is a preview feature, and a request opts in by naming the beta `self-hosted-files-2026-12-09`. An upload is otherwise identical to an upload on the hosted service, so existing upload code needs only this addition.

| Client | How the files beta is sent | Managed Agents beta on session requests |
|---|---|---|
| cURL | In the `anthropic-beta` header | `managed-agents-2026-04-01` is also needed when listing a session's events and files for download |
| SDK | With each call, not once on the client | Session calls add it for you |
| `ant` CLI | With `--beta` | Add `--beta managed-agents-2026-04-01` to session commands |

In Python, per-call passing means a `betas` argument:

```python
client = Anthropic()
betas = ["managed-agents-2026-04-01", "self-hosted-files-2026-12-09"]
files = client.beta.files.list(scope_id=session_id, betas=betas)
```

The `Anthropic()` constructor in that example receives no beta.

**Which requests need it.** Five kinds of request do: those that upload, list, read, download or use a file. If the beta is absent, the server returns `400`. "Use" is easy to overlook, because a message that refers to an uploaded file by its ID isn't a file-management request, yet it needs the beta as well.

**Where it must not go.** The hosted service refuses `self-hosted-files-2026-12-09`. A program that talks to both the hosted service and a self-hosted server should attach the beta only to requests for the self-hosted one.